**MCP tools marked as needing a person (Cowork in Claude Desktop)**

MCP tools that their server marks as needing a person were changed in Claude Desktop v3.6556.1 (2026-10-22) to ask only on the in-app card in Cowork. Their notifications have no Allow button, so approval can't be given from the notification. Scheduled tasks go on without those calls.